**Someone on my team mentioned Anthropic's "Finishing work" prompt for Claude Fable 5.2. What does it tell the model, and does it waive safety checks?**

It is suggested system prompt text for agents that end turns early. The opening asks for persistence:

```text
Please avoid stopping while you still owe work the user asked for. Be persistent and do not stop unless needed.
```

It also addresses the habit of pausing for direction:

```text
If you notice yourself inviting the user to redirect you or offering to wait, instead proceed on the next part of the task.
```

Confirmations are not waived. The final sentence reads: "This does not override the need for confirmation on risky or destructive actions."